**Saving a plugin's zip to disk from Python**

*I've got a plugin ID and a version ID for our Claude Enterprise organization. What does the Python SDK call look like to write the archive to a file?*

Use the streaming form of the Plugins API `download` method as a context manager, then call `stream_to_file` on the response:

```python
import anthropic

client = anthropic.Anthropic()

plugin_id = "plugin_01Hq3vX8kZcN2mB7pR4tY9wL"
version_id = "pluginver_01Km7tL4pR9xF5sU2zV3jP6q"

with client.organization.plugins.versions.with_streaming_response.download(
    version_id,
    plugin_id=plugin_id,
) as response:
    response.stream_to_file(f"{plugin_id}_{version_id}.zip")
```

The version ID is positional and comes first, while `plugin_id` is passed by keyword. It has to be an actual ID, since downloads do not take `latest`. Authenticate with an Enterprise Admin API key holding `read:plugins`. Building the file name from both IDs keeps different versions from overwriting each other.